**Picking which Claude model and cloud environment a Slack channel uses**

One Slack channel's sessions can be handled by a different Claude model than another's, and they can run in a different cloud environment too. Claude Tag makes both choices by scope, which can be a channel, a workspace or the entire organization. To decide where a scope's sessions run, use the Environment setting. To decide which model answers them, use the Model setting.